**`tool_choice` is just a request option, so changing it between turns can't affect Claude's prompt cache, right?**

It does affect it: changing `tool_choice` invalidates the messages cache. Two other changes have that same result in the Claude API, namely changing `disable_parallel_tool_use` and toggling whether images are present or absent.

In the cache's prefix hierarchy of `tools` → `system` → `messages`, messages is the last level, so these changes reach less far than modifying a tool definition, which invalidates all three. When your application has to vary `tool_choice` mid-conversation, consider placing your cache breakpoints (the `cache_control` markers) before the point where the variation happens.